**When the Mac keychain becomes readable too late for an MCP request**

Timing matters in `claude -p` and Agent SDK runs on macOS: a request to an MCP server can leave without the stored sign-in, and the keychain can become readable only afterward. The server rejects that request, and Claude Code reports `A request to MCP server "<name>" was sent without your stored credentials, so the server rejected it. The credentials are available now. Try again.` Versions earlier than v2.1.307 didn't show this text. With a locked login keychain, those runs reported that the server needed authentication.